`user_zak:read` is a Zoom classic OAuth scope described as "View user’s zak token". It is associated with exactly one API, Get the user's ZAK. The Zoom plugin for Claude, kept in the anthropics/knowledge-work-plugins repository, lists it in the User group of its classic scopes reference, a file that maps each Zoom scope to its associated APIs.